One message within a chat conversation has its own object type in the Claude Compliance API's documentation for chat messages. It appears under the heading "Message List Response", on the same page as the endpoint that retrieves a chat's message history and file metadata. The type that represents this individual message is called `MessageListResponse`.